**Finding the finished blocks after a pause on the Claude API**

Suppose a response finishes one block, begins a second, and then reaches `max_tokens` or the server timeout. When the request has the Resumable Messages beta enabled, the finished block is returned separately from the unfinished one. The field that carries finished blocks is `content`. Had the stop come during the very first block, that field would have nothing in it, since nothing was complete yet.